The technical lead at a small nonprofit has a tight budget. Some of her tasks are tiny, like renaming a field, and on busy days she runs several coding sessions side by side. She wants cheaper settings without wrecking results.

Claude Opus 4.7 in Claude Code has effort levels below the xhigh default that fit both cases. Anthropic says medium and low are available for cost-sensitive, latency-sensitive or tightly scoped work. Opus 4.7 is less capable on harder tasks at those levels than at higher ones, but it still outperforms Opus 4.6 running at the same effort level, sometimes with fewer tokens. Her small renames suit medium or low.

For the parallel sessions, Anthropic points to high, which balances intelligence and cost. It advises choosing high when running concurrent sessions or when wanting to spend less without a large quality drop.